When a feature on a customer's drawing takes its tolerance from the drawing's general tolerance note, does carrying that note onto the feature count as a guess? Under the claude-for-manufacturing plugin's intake form contract it does not: applying the note is treated as reading the drawing. The spec entry must then point to both places, the feature and the note, through its `source_ref`. The form, which `customer-inquiry-intake` emits, records such a spec with `reading_basis: general_note`.